**Which request settings are incompatible with a `max_tokens: 0` cache refresh on Claude? We use thinking on Fable 5.2 and sometimes force a tool.**

The Claude API rejects a `max_tokens: 0` request that sets `thinking.type: "enabled"`, structured outputs, or a forced tool choice. The default adaptive thinking on Claude Fable 5.1 and Claude Fable 5.2 isn't a problem, so your thinking setup is fine if you left it at the default. For workloads with any of those three settings, including your forced-tool calls, use the 1-hour prompt cache duration instead.

A fourth case is the top-level `compaction` parameter, which also triggers a rejection. Never replay a compaction-on-demand request as a keep-alive.